**Why some refusals come back with nothing to redeem**

A marketplace classifies product listings overnight in batches with claude-sonnet-5-6 and the beta `fallback-credit-2026-07-01`. Refused listings always show `null` where the developer expected a credit token to use on another model.

With fallback credit on the Claude API, `stop_details.fallback_credit_token` has a value only when every condition holds:

- The model supports fallback credit.
- The request read tokens from the cache or produced output another model can continue.
- The refusal meets any extra conditions for its category.
- The request isn't part of a batch.
- The refusal doesn't follow a tool call that failed to match your schema.
- The request doesn't turn on `resumption`.

Otherwise the token and `fallback_has_prefill_claim` are both `null`. Batching explains the marketplace's result. Those listings have to be retried without a token, or sent outside a batch in the first place.